An operations engineer supports a Model Context Protocol (MCP) server that several in-house applications call. When a request misbehaves, he wants to see which application sent it, and the app teams want to know which server answered. His stopgap has been asking each team to add a custom label of their own invention.

MCP specification revision 2026-07-28 set out standard keys for this (SEP-2575). Clients SHOULD identify themselves on each request with `io.modelcontextprotocol/clientInfo`, and servers SHOULD identify themselves in the `_meta` field of each result with `io.modelcontextprotocol/serverInfo`. The same revision removed the `initialize` handshake, so identification happens on every message exchange. Both rules are SHOULD rather than MUST, which makes them recommendations: he asks the teams to send `clientInfo`, adds `serverInfo` to his results, and keeps his server working when a request arrives without client identification.